Refresh tokens for people who sign in with Claude (beta) should be requested during a sign-in that starts in your product. The connector flow is the wrong place. When your authorization server signs someone in while they add your connector in Claude, a sign-in request with `offline_access` in `scope` can end the refresh token that your product already holds for that person, so omit it there.